**New to this. Should I invent tricky prompts to test Claude Code with, and how many do I need?**

Use real work. In Claude Academy's AI-native SDLC playbook, a platform engineer collects 20 to 50 real tasks from the team's recent work, and each task comes with its expected or accepted outcome. Every task is then written up as an eval, which has two parts: the prompt given to Claude Code, and the checks that define an acceptable result. The playbook's examples of such checks are that tests pass, lint is clean, behavior is unchanged, and policy is followed. A merged pull request is one source for such a task, and the playbook's sample eval comes from one.